**Why middleware-handled Claude requests carry `fallback-credit-2026-07-01`**

Requests passing through the Claude SDKs' beta refusal fallback middleware include the beta `fallback-credit-2026-07-01` by default. In Go and PHP it is sent in every case. In Python, TypeScript, C#, Java, and Ruby it is a default value that you can change. Emptying the list removes all added betas, with the consequence that a refusal has no credit token to pass to the retry. The setting that controls this in those five languages is the middleware's `betas` option.